**Q: Our counsel asked which documents to read before engineering adds a Claude login. I assumed our main Anthropic contract was the only one. Correct?**

Add a second document to the list. Signing in with Claude, the feature that lets people log in to your application with a Claude account, is classed as a Beta Service. That makes it prerelease software provided under both of these:

- Your agreement with Anthropic, such as the [Commercial Terms of Service](https://www.anthropic.com/legal/commercial-terms)
- The [Service Specific Terms](https://www.anthropic.com/legal/service-specific-terms)

Counsel may also want to know what beta status means in practice. Endpoints, parameters, and behavior can change during the beta, and the feature might not be suitable for production use.